A fallback in an MCP App view covers the case where Claude blocks the origin of an embedded site for a directory connector, meaning a connector listed in the Connectors Directory. In that case the view still opens, but the `<iframe>` doesn't show the website. Claude displays no message about the block, so the developer should have the view show a fallback of its own.